When Claude asks for a tool to be run, application code has to read the request, send back the outcome, and deal with failures. Each of these jobs maps to a name in the Claude API. Reading the request means parsing a `tool_use` block, returning the outcome means formatting a `tool_result` response, and errors are handled with `is_error`. Claude Platform groups these three tasks under the topic of handling tool calls.